**From success criteria to a better summarization prompt**

Improving a prompt requires a way to tell whether its output is good enough. For legal summaries generated through the Claude API, that starts with defined success criteria. Summaries are then assessed against them systematically, using measurements as well as qualitative judgment. A first draft is often not production ready and needs testing and tuning. The tool that makes such optimization possible is a strong empirical evaluation.